A marketing coordinator is about to start a long skill-building session in Cowork. She worries that a step will get dropped along the way, especially the one where she looks at the test results herself.

Anthropic's skill-creator skill, in the `anthropics/claude-plugins-official` GitHub repository, addresses this with a task list. It asks Claude to add the steps of its core loop to its TodoList, if it has one, so that none are forgotten. Those steps run from figuring out what the skill is about, through drafting, testing and evaluating, to packaging the final skill.

For Cowork, the skill names one item specifically, to make sure it happens: "Create evals JSON and run `eval-viewer/generate_review.py` so human can review test cases". That script generates the eval viewer, which the skill says should be generated for the human after tests run and before Claude revises the skill.